**Keeping a credential out of a shell temp file**

A here-string such as `<<<"$body"` is normally a good way to feed the `ant` CLI a Claude API request body, yet the shell can write that body to a temp file. That matters when a required field contains a secret, as `auth` does on the beta command `ant beta:vaults:credentials create`. For that case, pipe the variable with `printf`:

```sh
printf '%s' "$body" | ant ...
```

The usual hazard of piping, a request silently sent without its body, doesn't apply here: should `ant` miss the body carrying that required field, it halts without sending anything.